# How to count tokens for Claude on Amazon Bedrock

Token counting reports the size of a Message's input without creating the Message. These steps do it for Claude Opus 5.5 on Amazon Bedrock with curl.

1. Set `AWS_REGION`, `AWS_ACCESS_KEY_ID`, `AWS_SECRET_ACCESS_KEY` and `AWS_SESSION_TOKEN` in the shell.
2. Target `https://bedrock-mantle.$AWS_REGION.api.aws/anthropic/v1/messages/count_tokens` with a POST. The path begins with `/anthropic`.
3. Sign the call with AWS SigV4 through curl's `--aws-sigv4` option, using `bedrock-mantle` as the signing name. Pass the key pair with `--user` and the session token in the `x-amz-security-token` header.
4. Send the header `anthropic-version: 2026-10-21`.
5. Write the model ID with the `anthropic.` prefix: `anthropic.claude-opus-5-5`. The plain form `claude-opus-5-5` is the one used by the Claude API and by Claude Platform on AWS.

```bash
curl https://bedrock-mantle.$AWS_REGION.api.aws/anthropic/v1/messages/count_tokens \
    -H 'Content-Type: application/json' \
    -H 'anthropic-version: 2026-10-21' \
    --aws-sigv4 "aws:amz:$AWS_REGION:bedrock-mantle" \
    --user "$AWS_ACCESS_KEY_ID:$AWS_SECRET_ACCESS_KEY" \
    -H "x-amz-security-token: $AWS_SESSION_TOKEN" \
    -d '{
          "messages": [{"content": "Hello, world", "role": "user"}],
          "model": "anthropic.claude-opus-5-5"
        }'
```

6. Read `input_tokens` from the result. The `count_tokens` method returns a `MessageTokensCount` object, and `input_tokens` is its only field. A 200 response takes the form `{"input_tokens": 2095}`, where the number depends on what was sent.

The value of `input_tokens` is the total across the supplied messages, system prompt and tools. If the real request has a system prompt or tool definitions, include them in the counting body so that the total reflects them.